**Q: Is a Claude API access token safer to hand to my agent than a full key? I'm new to this and want confirmations to keep working.**

Give it neither. In Claude Managed Agents (beta) with async tools, the agent calls tools from scripts, and a script can act with any credential that its calls can use. That applies equally to a Developer API key and to a Claude API access token.

The specific danger is self-approval. If a script's calls can use either credential, the script can confirm its own call. A call that was supposed to wait until you allow it could then start with no human decision behind it. For confirmations to mean something, keep both kinds of credential away from the agent and out of reach of its scripts' calls.